A reply from the Claude Messages API can mix text blocks with blocks of other types, such as `tool_use`, in its `content` array. To print everything that was written as text and pass over the rest, a shell script filters the array on `type` and pulls `text` from each match, however many there are. Given the JSON in `$response`, the `jq` expression for this is:

```bash
echo "$response" | jq -r '.content[] | select(.type == "text") | .text'
```